# Questions and Answers on Reading Browser Tool Use Blocks in the Claude API

**How is a browser toolset call recognized in the beta Messages API?**
Its `type` is `"tool_use"` and its `toolset_name` is `"browser"`. The block also carries an `id`, a `name` and an `input` object.

**Which field identifies the action?**
The `name` field does. Its values include `find`, `form_input`, `get_page_text` and `file_upload`.

**What format does the `id` follow?**
It is a string matching `^[a-zA-Z0-9_-]+$`.

**Can a block show who made the call?**
Yes, through `caller`, a field of type `BetaToolUseCaller`. It indicates whether the model invoked the tool directly or a server tool did so on the model's behalf. The field is optional.

**Which tab does an action affect?**
For `find`, `form_input` and `get_page_text`, the input accepts `tab_id`, an optional string or null naming the tab to act on. The active tab is the default when `tab_id` is omitted.

**What does a `file_upload` call require?**
A `BetaBrowserFileUploadToolUseBlock` has an input of type `BetaBrowserFileUploadInput`, which sets a file-input element to one or more files. The target must be an element reference, an identifier returned by an earlier `read_page` or `find` result. The input also needs at least one of `paths` or `document_ids`. In this example, the `id` and the file path are illustrative:

```json
{
  "type": "tool_use",
  "id": "example_call_2",
  "name": "file_upload",
  "toolset_name": "browser",
  "input": {
    "target": { "type": "ref", "ref": "ref_7" },
    "paths": ["/tmp/photo.png"]
  }
}
```